An IT administrator is writing a staff note about which of Anthropic's Claude creation tools are switched on without anyone acting. Claude Design, Claude Slides, Claude Docs, and Claude Data are on by default today. Claude Sheets, Claude Whiteboards, and Claude Motion will be on by default starting January 6, 2027, and admins can turn them on sooner or keep them off.

He should check whether an exception applies before sending the note. In organizations that are HIPAA-enabled, have organization-wide zero data retention (ZDR), or use customer-managed encryption keys (CMEK), nothing turns on by default and some types aren't available. Claude Whiteboards also isn't available to organizations with K-12 terms or a hybrid deployment.